An engineer at an outdoor-gear shop notices that product searches return long results, and a shopper's conversation may involve several searches. He wants later calls to reuse those earlier results instead of processing them afresh, without littering the saved history with cache marks.

In Anthropic's commerce-agents reference agents, this is the job of the rolling breakpoint:

```python
build_request_messages(messages, rolling_breakpoint=...)
```

The function, in `commerce_common/prompt_assembly.py`, marks the last persisted block of the conversation on the outgoing request only. The next call then reads the earlier rounds from cache, search payloads included. Because the mark exists only on the request being sent, the stored conversation stays unmarked. The commerce-prompt-caching skill lists persisting the marker among the things that break a cache hit, since the stored conversation would gain one marker per turn.